**Q: How does Claude in Slack get at our Drive files when I ask in a channel? Can it reach the same things everywhere?**

Not necessarily, because reach is configured channel by channel. A Claude Tag session started in a Slack channel works through that channel's connections, meaning the links to outside tools that were set for it. Suppose someone in `#launch-week` asks where launch prep stands and Claude cross-checks the launch plan: it reads that plan through the `#launch-week` Drive connection. A session in a different channel reaches whatever that other channel was granted, so the channel where you ask determines which external systems Claude Tag can use for the task.